What does an agent see when it asks for a web page on a host that its environment never permitted? In Claude Managed Agents it sees an error result where the page content would have been. This happens when the environment (the template for the session's container) uses `limited` networking, which denies access by default, and the URL's host has no match among the permitted hosts. The tool being called is `web_fetch`, and the list it is matched against is `allowed_hosts` in the `networking` block.